Rewording what a Claude Tag Bundle tells Claude means sending the complete new text, because the text replaces the stored version exactly as sent, with no trimming. Sessions in progress hold on to their original instructions. A request that doesn't mention instructions leaves them alone. In the Claude Tag API, a beta restricted to Claude Enterprise organizations, the request that does this is Update Bundle, and the field to set is `instructions` (`Instructions` in the C# and Go SDKs).